A new Claude Platform on AWS organization is independent of your existing Anthropic organization, and the two can serve traffic in parallel. No hard cutover is needed. You can shift workloads gradually, on your own schedule, until all traffic is on the new organization. Billing stays separate during the transition, and the existing organization keeps its current billing.